**What exactly gets hashed when an Access Transparency event goes into the transparency log? The raw API response?**

No, the raw response body is not what gets hashed. In the Access Transparency transparency log, a beta feature read through the Claude Compliance API, each event becomes a leaf entry with two parts. First comes a single schema-version byte. After it comes canonical JSON, following RFC 8785 (the JSON Canonicalization Scheme), of the fields that belong to that version. The values are taken from the event exactly as the Activity Feed (`GET /v1/compliance/activities`) serves it.

A leaf version is a fixed set of fields, and every field in the set is marked either required or optional. The version byte therefore tells you which field set the JSON after it follows.